Mei, a developer at a property management company, built a prompt that has Claude sort tenant messages by urgency. She included one sample message with its correct label, and ordinary messages are handled fine. The odd ones go wrong: a message reporting two problems at once, or a calm note that mentions a burst pipe.

Her prompt is one-shot, meaning it gives Claude a single input/output example to establish the pattern. The better fit here is multi-shot prompting, which supplies multiple examples covering different scenarios. Multi-shot is the choice when a prompt needs to handle various edge cases or show different types of valid responses.

Mei keeps her original pair and adds one for the two-problem message and one for the calm but urgent note. Each message goes in `<sample_input>` tags and each correct label in `<ideal_output>` tags.